`CLAUDE_CODE_AUTO_COMPACT_WINDOW`, the environment variable that sets Claude Code's compaction threshold, reads a number without a suffix literally as tokens. This differs from the `/autocompact` command:

```text
CLAUDE_CODE_AUTO_COMPACT_WINDOW=200   # 200 tokens
/autocompact 200                      # 200,000 tokens
```

Starting with Claude Code v2.1.304, the variable also understands `k` for thousands and `M` for millions, so `200k` and `1M` are valid values.